**Removing a secret from a Claude conversation history**

Deleting a secret, personal data, or injected text from stored messages takes a second step on Claude models with preserved thinking, such as Claude Fable 5.2 and Claude Haiku 5.5. Find the earliest point where the content shows up, then strip out all thinking blocks after it. Thinking blocks are Claude's reasoning from earlier turns, and the model has to work without the ones you delete. For incoming files that your user wouldn't expect Claude to trust, use one content type only: the `tool_result` block.